Some resources on a Model Context Protocol (MCP) server hold structured JSON and others hold plain text documents, and a client should handle both. The Python client in the Claude Academy course "Introduction to Model Context Protocol" returns a parsed object for JSON and unmodified text otherwise:

```python
if isinstance(resource, types.TextResourceContents):
    if resource.mimeType == "application/json":
        return json.loads(resource.text)

return resource.text
```

Parsing happens only when both conditions hold: the item is a `types.TextResourceContents` and its `mimeType` equals `application/json`. This branch lives in the client's `read_resource` function.